**Q: Our agent has been compacted a few times, and we keep every compaction block in the history we send to the Claude Messages API. More context is harmless, isn't it?**

Not here, because the request gets rejected. When `messages` holds more than one `compaction` block with content, the Claude Messages API returns HTTP 400 with `error_code: "compaction_block_ambiguous"`. The fix is to send only the block that the conversation returned last. If your conversation has returned three `compaction` blocks with content over its life, include the third and leave out the first two. The error's `details` is a `CompactionBlockAmbiguousErrorDetails` object, which carries the same `error_code` value.